**Claude Mythos 5.2 rejected a request over thinking blocks. What exactly counts as a failure here?**

Claude Mythos 5.2 has preserved thinking, so requests that return thinking blocks go through a prefix check on the Claude API. Two kinds of request fail it.

One kind changes what came before a block. If `system`, `tools`, or an earlier message differs from what it was when Claude produced the block, the check fails.

The other kind disturbs the blocks themselves. If a thinking block that sits between other thinking blocks was left out, or moved to a different position, the check also fails. A request can therefore keep its system prompt, tools and user messages unchanged and still be rejected because a middle thinking block went missing.